**Q: I thought MCP was basically just a way to give Claude tools. Is there more to it?**

Tools are only one part. The Model Context Protocol (MCP) has three core primitives: tools, resources, and prompts. These three are what connect Claude to external services, so thinking of MCP as tools alone leaves out resources and prompts. To work with all three hands-on, Claude Academy's Introduction to Model Context Protocol course covers them while you build MCP servers and clients from scratch with the Python SDK.